Every bank statement line gets its own confirmation from a person when a business works through the Taokeh connector for Claude. The lines land in a review queue and are confirmed there one by one. Taokeh is accounting software for Malaysian small businesses, and its connector is listed in the Claude marketplace.